**Retrying a Compliance API request after 429 Too Many Requests**

A 429 Too Many Requests response from the Claude Compliance API (the `/v1/compliance/*` endpoints) is retryable, under two rules. First, pause for the number of seconds in the response's `retry-after` header. Second, send the retry with the pagination cursor unchanged. The cursor records your position in a paged list, and the refused request returned no data, so the cursor obtained from the last page that succeeded still points to the right place.